Why does a long Claude API conversation not pay the cache write premium on its full history at each turn? In a steady multi-turn loop, a request finds the accumulated history already in the prompt cache and reads it. What remains to be stored is only the material the last turn contributed. The charge follows the same boundary, because Claude bills a cache write just for the part of the prompt that lies past the highest cache hit.